The copy/paste validation commands in the Meeting SDK 5-Minute Preflight Runbook, from the partner-built Zoom plugin in Anthropic's knowledge-work-plugins repository, are two `curl` calls against a Zoom Meeting SDK app:

```bash
# 1) Verify signature endpoint responds with JSON
curl -sS -i "$MEETING_SDK_BASE_URL/api/signature"

# 2) Verify app page is reachable and returns HTML
curl -sS -i "$MEETING_SDK_BASE_URL"
```

The first targets the signature endpoint and the second targets the app page. The expected outcome is valid JSON and valid HTML respectively, not generic 404 or 502 pages.